Analysts, portfolio managers and investors who prepare pre-FOMC briefings (briefings ahead of Federal Open Market Committee meetings), earnings previews and recaps, due diligence, competitor tracking or stock research are the intended users of one Claude marketplace entry. That entry, Bigdata.com, states that it needs no setup and that connecting takes seconds.